**Three clocks in one handoff**

At a warehouse-robotics firm whose product explains fault logs with Claude, the engineer is in Rotterdam and the admin is in Denver. They need to pick a time slot for connecting an AWS account to Anthropic, and each has heard a different deadline.

A request for access to zero data retention (ZDR) for end customers on Amazon Bedrock has three separate limits:

| Limit | Applies to |
| --- | --- |
| At least one hour left | The engineer's AWS CLI session, so the role must allow sessions longer than an hour |
| One hour | How long the portal link with the application token works |
| 10 minutes | The admin's window, once the Anthropic Verification Portal opens, to sign in, link the account and accept the terms |

The engineer should run the request only when the admin is ready. Should the 10 minutes lapse, the fix is to request access in AWS again.